**Q: We're hiring in a country where we've never had staff. I gather we still need outside counsel even with the employment-legal plugin. Do I have that right?**

You do. Anthropic's Employment Counsel Plugin (`employment-legal` in anthropics/claude-for-legal) lists outside counsel as a prerequisite. Its README states: "No country-specific or jurisdiction-specific legal advice is produced without outside counsel engagement on any close call or new jurisdiction."

The condition has two triggers, a close call or a new jurisdiction. A country where your company has never had employees falls under the second. A close call triggers the same requirement even in a place where you already operate.